**Q: I edited a SCIM group mapping in Claude Enterprise to give one team a different seat role and saved it. I assumed the background sync would handle the rest, but the existing team members still have their old roles. What did I miss?**

You need a manual sync. When you update seat provisioning or seat roles through group mappings in a Claude Enterprise organization, existing members aren't resynced automatically.

After saving a new mapping, click "Sync" to recompute roles and seat tiers for existing members. The button is at Organization settings > Organization and access, in the User provisioning section. The admin console shows a preview of how many members the sync will add, remove or modify, so review those numbers before confirming.